**Zoom For Government (ZFG) and the Video SDK key**

Zoom For Government, abbreviated ZFG, requires its own SDK key when it is used with the Zoom Video SDK. According to the framework-integrations guide in the Zoom plugin for Claude (anthropics/knowledge-work-plugins, `partner-built/zoom-plugin`), that separate key comes from marketplace.zoomgov.com. The guide states this requirement before describing its two setup options for ZFG: a ZFG-specific package version and a custom web endpoint.